**Q: My Claude Code worktree lives on a network share. When I come back to the session, the message mentions `its recorded path`. Can't Claude Code resume there like anywhere else?**

It can't. Claude Code doesn't resume into a worktree at a network path.

A worktree message that says `its recorded path` has two possible fixes. First, check whether you can open every folder on that path; if one won't open, restore your access to it. Otherwise, recreate the worktree at a local path, which is what a worktree on a network share requires. The old directory stays on disk, so salvage any changes you need from it before you recreate the worktree.